**A new path was added and the old one vanished**

A game studio lets Claude read the `/docs/` area of its engine vendor's site. A developer wants the changelog too, so he updates the rule with only the new pattern. Afterwards the stored rule no longer lists the docs pattern.

The rule is a domain entry in a Claude Tag Bundle, managed through the Claude Tag API (beta, Claude Enterprise organizations only). Updates are partial: omitted fields keep their values, even fields inside the `match` object that selects requests. A list that is sent, however, replaces the stored list completely. He must send both patterns, as in this Python SDK call:

```python
client = anthropic.Anthropic()

domain = client.beta.organization.claude_tag.bundles.domains.update(
    "apr_01Tk7mWb4XcQ9dF2yLs8Vn3e",
    bundle_id="capp_011CZkZjLP1cWxj5EtMmdgbq",
    match={"path_patterns": ["^/docs/", "^/changelog/"]},
)
```

The call omits `ports`, `methods`, and `action`, so those stay as they were.